`context.addLabel` is called twice at the end of the Finance Email Tracker, the example TypeScript listener in the UI State and Components Specification of the email-agent demo (anthropics/claude-agent-sdk-demos). Once the UI state is saved, the email gets `Finance` and `Finance/<category>`, and the result has `executed: true` with both labels listed in `actions`. A try/catch around the handler body turns any error into `executed: false` with the message in `reason`.

```typescript
await context.addLabel(email.messageId, 'Finance');
await context.addLabel(email.messageId, `Finance/${classification.category}`);

return {
  executed: true,
  reason: `Tracked ${classification.type} of $${classification.amount} in ${classification.category}`,
  actions: [`labeled:Finance`, `labeled:Finance/${classification.category}`]
};
```